Six tool names fall outside the widget, chart and dashboard tools in the Claude connector for Sisense. Three begin with "get": `getDataSources`, `getDataSourceFields` and `getDataPreview`. The other three are `buildQuery`, `loadSkill` and `listPulses`, the last of which refers to Sisense Pulses. All six are part of the tool list of Sisense MCP in the Claude marketplace.